**Documenting heightened and clean-team matters in ip-legal**

Three things get written down when a client matter in the ip-legal plugin (Anthropic's claude-for-legal repository) is marked heightened or clean-team instead of standard: the reason for that level, who may see the matter's files, and whether cross-matter context is permissible for it even if the practice has turned that reading-across-folders setting on globally. The matter-workspace skill's `matter.md` template reserves a section for these answers, titled "Notes on confidentiality".